The parameter `mount_path` sets where a file is mounted in a Claude Managed Agents (beta) sandbox, and it has three spellings. The default, which the Python SDK uses, is `mount_path`. Java and PHP write it as `mountPath`, and C# and Go write it as `MountPath`. Under each spelling it is optional, and its value is rooted under `/mnt/session/uploads/`. A Python entry with the default form:

```python
{"type": "file", "file_id": "file_abc123", "mount_path": "/data.csv"}
```